Given the plain text "The grass is green. The sky is blue." titled "My Document", a Claude API citation of the second sentence spans positions 20 to 36. Position 20 is counted from zero and is included, while 36 is excluded.

```json
{
  "type": "char_location",
  "cited_text": "The sky is blue.",
  "document_index": 0,
  "document_title": "My Document",
  "start_char_index": 20,
  "end_char_index": 36
}
```

The quoted words arrive in `cited_text` at no cost in output tokens. Plain text citations of this kind have the type `char_location`.